Testing a policy before deployment shows whether the Claude apps gateway will fail at boot on its Claude Desktop settings. Recent gateway versions tolerate most unfamiliar keys in a `desktop` block, yet cases such as these two still stop startup: a value missing from a known key's fixed list of choices, and a name that looks like a misspelling of a settable key. For a misspelling, such as `disable_auto_updates` written for `disableAutoUpdates`, the error proposes a name. Move the gateway to the latest release when a newer Claude Desktop really has that name or value, and otherwise fix or delete the entry.